**Q: Isn't Claude's Microsoft 365 connector strictly read-only?**

It is read-only until a Microsoft Entra admin grants write scopes by consenting to the updated permission set, and write tools are enabled for the organization. With write tools on, Claude can:

- send email and manage drafts and calendar events
- update mailbox settings
- create and update files in OneDrive and SharePoint
- post or reply in a Microsoft Teams channel, send a chat message, or start a new chat on the user's behalf

Every action stays within the member's existing Microsoft 365 permissions. In Teams, Claude's write ability is limited to sending messages: it can't change Teams settings or permissions, even with write tools enabled.